**Support thread: "files disappeared" and "files won't disappear"**

*Two questions from one team that uses an Amazon S3 bucket as customer-owned storage for Enterprise Frontier Safeguards (EFS, in beta). The expiry period for Safety Case files and the team's responses is `review_expiry_days` in Terraform and `ReviewExpiryDays` in CloudFormation.*

**Question 1.** We reduced the number last week, meaning it only for future files. Older Safety Case files have now expired. Why?

**Reply.** A new number covers the files already in the bucket as well. Lowering it can expire older files and can also remove earlier versions that were still being kept.

Check for an unintended reduction too. Terraform needs `review_expiry_days` on each apply, and an apply that omits it falls back to the default of 2,555 days. For a bucket that had been set to 4,000, that fallback is itself a lower number.

**Question 2.** A colleague deleted one response file, but it still shows up as an earlier version. Is that a fault?

**Reply.** No. A file that is deleted, replaced, or expired remains as an earlier version for the configured number of days over again. With a setting of 4,000, that means another 4,000 days. Deleting all of the file's versions removes it immediately.

**Follow-up.** Our summaries go away much faster than anything else.

**Reply.** Summaries have tighter limits. One expires after 28 days when that is sooner than your number, and its earlier version is kept for 3 days at most.